`LanguageModelError.contextSizeExceeded` is raised by the beta Claude for Foundation Models Swift package in two situations: a request over the API's size limit (HTTP 413), and an invalid request whose error message contains the word `context`. Despite the name, it does not cover the usual error for a prompt that is too long. That one reaches the app as an API error type the package does not make public.